Claude Ship, the set of agents for GitHub pull requests made up of Code Review, PR Steward, and Claude Approvals, is available on Team and Enterprise plans. Code Review is generally available, and the other two agents are in public beta. The agents aren't available to organizations that have Zero Data Retention enabled, the HIPAA configuration applied, or customer-managed encryption keys, and Claude Approvals has further limits of its own.